The worker's IAM role, in a self-hosted Claude Managed Agents (beta) deployment on Claude Models on Google Cloud (Anthropic managed), applies to every workspace in the Google Cloud project. The worker is the process you run to claim work items and serve sessions. Since its role spans the whole project, creating separate workspaces inside that project does not limit what the worker can reach.